# Whiteboards, databases, folders and custom content in Confluence Cloud

The confluence plugin in Anthropic's claude-tag-plugins repository includes an endpoint reference for the Confluence Cloud REST API. Besides pages and blog posts, it describes several other kinds of content under the v2 API at `/api/v2/`.

Whiteboards are created with `POST /api/v2/whiteboards`, whose body is `{"spaceId","title","parentId"}`. One whiteboard is fetched or deleted with `GET/DELETE /api/v2/whiteboards/{id}`. Appending `/direct-children`, `/descendants` or `/ancestors` to that path shows the whiteboard's place in the content tree, and `/operations` covers permissions. These endpoints have no body-format parameter, because whiteboard content isn't readable via REST.

A Confluence database takes the same three body fields, sent to `POST /api/v2/databases`, and `GET/DELETE /api/v2/databases/{id}` fetches or deletes it. Folders are created with `POST /api/v2/folders` and fetched or deleted at `/api/v2/folders/{id}`. A Smart Link, also called an embed, is added to the content tree with `POST /api/v2/embeds`, and its body adds a fourth field: `{"spaceId","title","parentId","embedUrl"}`.

Custom content means content types that an app defines. `GET/POST /api/v2/custom-content` requires the `type` parameter and also accepts `space-id`. The call `GET /api/v2/pages/{id}/custom-content` filters to one page, while `GET/PUT/DELETE /api/v2/custom-content/{id}` acts on a single item.

The v2 API has no search endpoint. Searching is done through the v1 endpoints under `/rest/api/`, which take queries in Confluence Query Language (CQL): `/rest/api/content/search` for content, `/rest/api/search` for everything, and `/rest/api/search/user` for users.